**Q: I'm new to this plugin. Beyond the verdict and the confidence level, what else has to go in the determination part of claude-for-manufacturing's supplier-caused flag?**

Five more fields are required. `contract_version` is an integer, `site` is a string, and `ncr_ref` names the originating nonconformance report (NCR). The boolean `is_leading_candidate` says whether this cause was the top-ranked causal chain or a lower one, and `competing_candidates` is a list of strings giving the other candidate causes and their standing. One field in the block is looser: `capa_ref` points to the 8D report where one has been drafted, may be null, and is marked "Degrades" instead of required. These lines come from the contract's worked example:

```yaml
contract_version: 2
site: Fairview
is_leading_candidate: true
```